`thinking-binding-controls-2026-08-01` is a beta header that adds data to a Claude Messages API stream. Under it, the `Message` object in the opening `message_start` event also carries the `input_transformations` array. If a server-side fallback happens mid-stream, the array is sent once more in the final `message_delta` event, this time holding the serving model's entries.